**Q: I manage our company's Claude account, and people are asking for Projects. What has to be enabled?**

For a Team or Enterprise organization, an Owner needs to turn on three settings, in this order:

1. **Cloud sessions**, at **Organization settings > Claude Code**.
2. **Chat and Cowork unified**, at **Organization settings > Capabilities**.
3. **Project coordinator**, at **Organization settings > Projects**.

Check the organization and seat requirements first, because some organizations can't use Projects. These include organizations with HIPAA enabled, Zero Data Retention, customer-managed encryption keys (CMEK), or some custom data retention settings. On Enterprise, members need a seat type other than **Lite**. On a Team plan, **Project coordinator** can be on by default. Projects, where Claude coordinates tasks as parallel threads, are in public beta.